**Q: What API call does each turn make in the Claude Cookbook's `InstantCompactingChatSession`? Is it cached?**

Each turn of this class, from the "Session memory compaction" recipe, makes one chat call through the Anthropic Python SDK, with `client = anthropic.Anthropic()` and `MODEL = "claude-sonnet-4-6"`:

```python
response = client.messages.create(
    model=MODEL,
    max_tokens=3500,
    system=self.system_message,
    messages=add_cache_control(self.messages),
)
assistant_message = response.content[0].text
self.messages.append({"role": "assistant", "content": assistant_message})
```

The call is set up for prompt caching. `add_cache_control` is a helper defined in the recipe that places `cache_control` on the last user message. It also converts all messages to list format for consistency, because prompt caching needs the message prefix structure to be identical between requests. The text in `response.content[0].text` is then appended to the history as the assistant message.